Halfway through a long budget presentation, the write-up that Gareth's script saved simply stopped mid-sentence, and nobody noticed until a colleague searched for the last slides. He had asked `claude-sonnet-5-5`, through the Claude API, to wrap its narration in `<narration>` tags.

The Claude Cookbook recipe on charts, graphs and slide decks guards against this. It extracts the narration with a regular expression that needs both the opening and closing tag, and raises an error reporting `stop_reason` when no complete block exists. In this Python code, `narration_response` is the final message from the Anthropic Python SDK and `completion` is its joined text:

```python
import re

pattern = r"<narration>(.*?)</narration>"
match = re.search(pattern, completion.strip(), re.DOTALL)
if match:
    narration = match.group(1)
else:
    raise ValueError(
        f"No complete <narration> block found (stop_reason={narration_response.stop_reason!r}). "
        "If stop_reason is 'max_tokens', the response was truncated: raise max_tokens above."
    )
```

A `stop_reason` of `'max_tokens'` tells Gareth the response was truncated, so he raises `max_tokens` and runs the request again.